Devon maintains an internal Model Context Protocol (MCP) server written in Python and is pairing remotely with a colleague. He has picked a tool in the browser test page and filled in its input. His colleague, working from memory, says to hit "Run Tool", but no button on Devon's screen carries that label.

Both of them mean the same action in the MCP Inspector, the testing interface built into the Python MCP SDK. The label depends on the version. Inspector version 1 called the button "Run Tool". Version 2, which `mcp dev mcp_server.py` now starts and which needs Node.js 22.19 or later, calls it "Execute Tool". Devon clicks "Execute Tool" to run the selected tool with the inputs he entered, then checks the result for success and the output he expected.